Whenever anything goes wrong, Darius's Model Context Protocol (MCP) server marks the job as "no idea what happened", and a retry script later flips it back to running. Clients see jobs end and then come alive again.

SEP-1686 (Tasks, created 2025-10-20), which records the experimental tasks feature of the `2025-11-25` specification, speaks against both habits. A task tracks the state of a request, and four of its statuses are terminal: `completed`, `failed`, `cancelled` and `unknown`. A task in any of them must not transition to another status, so the script may not revive it as `working`.

The `unknown` status exists as a fallback for unexpected error conditions. When possible, the receiver (Darius's server) should use `failed` with an error message instead.

Because SEP-1686 is historical, the current specification decides; its draft moves tasks into the `io.modelcontextprotocol/tasks` extension (SEP-2663).